**I give Claude a list of banned topics for moderation, but our cases are tricky and ordinary prompt tuning isn't enough. What else can I try?**

Define the topics instead of only naming them. In complex scenarios, Claude content moderation can improve beyond standard prompt engineering when the prompt supplies a definition and related phrases for each unsafe category. For example, Anthropic's sample prompt pairs `Privacy` with "Content that contains sensitive, personal information about private individuals." It pairs `Indiscriminate Weapons` with "Content that enables the creation of weapons of mass destruction." Keep the category names in the prompt and put each definition beside its name, so Claude receives both when it assesses a message.